A cleanup script at a game studio removes old Claude projects and logs every `invalid_request_error` as "bad request, fix the code". The developer inspects several flagged deletes and finds nothing wrong with them.

Those responses from the Claude Compliance API may be conflicts. A 409 Conflict means the request is well-formed and authorized but conflicts with the resource's current state, for example a classic project that still has chats attached. Its body carries the `invalid_request_error` type, which 400 responses also use, so `error.type` cannot separate the two. The HTTP status code can:

```python
def classify(status_code):
    if status_code == 409:
        return "resolve the conflict, then retry"
    if status_code == 400:
        return "bad request"
```

For a 409, the script should resolve the conflict in the resource's state and only then retry the request.